Applications, projects, workspaces and support tickets are the subjects of five tools on one Claude marketplace page. Three names cover the first three subjects: `get_my_applications`, `get_my_projects` and `get_my_workspaces`. The remaining two concern support tickets, namely `get_my_support_tickets` and `get_support_ticket_details`. Together these make up the tool list shown for the Epiq Access plugin, which connects Claude to the Epiq Access platform.